Three parties decide how long data stays available through the Compliance API. Users, by default, determine the life of cloud session transcripts other than Claude Tag, although sessions that Claude starts from a chat also fall under the organization's retention policy. An organization holds the controls for Claude Tag transcripts and for chats, files and projects, which a user may still delete earlier. Anthropic is responsible for the 6-year Activity Feed records, and for local session transcripts from users' machines whenever no custom period has been set by the organization.